Turning off Claude's memory outside Code became possible for some admins with a change Anthropic announced on Dec 10, 2026. The option applies when an organization routes Claude Desktop's inference through a provider it has configured itself. Anthropic calls that arrangement Claude Desktop on third-party (3P), and it published the change as memory controls for Claude Desktop on third-party (3P).